The identifiers `bedrock-mantle` and `bedrock-runtime` differ in their documentation titles by one preposition: the first goes with Claude in Amazon Bedrock, the second with Claude on Amazon Bedrock. Both belong to the AWS platform for Claude that a partner operates, where the request size limit is 20 MB (its documentation has the current value) and where Claude Managed Agents can be used. That platform is Amazon Bedrock.